**How to update writing-style instructions when moving to Claude Fable 5.1**

Prompts written for Claude Fable 5 should perform well on Claude Fable 5.1 unchanged, but three writing habits differ enough to check.

**Step 1: Check prose density.** Claude Fable 5.1 uses few stock phrases and rarely leaves jargon unexplained. Sometimes, however, it writes more densely than Claude Fable 5, with longer sentences and fewer paragraph breaks. The remedy is to name and define the anti-pattern, mannered prose, which means using metaphor and flourish where a direct statement would do. An example is writing "a dial worth turning" for "a parameter worth varying." A user message is the preferred place for the instruction, and the system prompt also works. This short form tends to be effective too:

```text
Please remove all mannered prose.
```

**Step 2: Find anti-formatting rules.** Many prompts discourage bullets and bold because earlier models overused them in chat. Claude Fable 5.1 leans the other way: less bold, and a lower tendency to use headers, lists or quotation marks. Delete those rules or replace them with one that says when formatting fits. Lists suit explicit requests and multifaceted content. Plain prose suits conversational, personal or emotional exchanges, and any request for minimal formatting.

**Step 3: Read the summaries for unmarked quotations.** Compared with Claude Fable 5, Claude Fable 5.1 more often carries passages from a summarized document into its answer without marking them as quoted. Put one complete example in the system prompt, made of a user request, a correct response, and a sentence explaining why that response is correct. A good model answer rewords the claims as indirect speech and marks the one short phrase it quotes.